During code review, Ingrid notices that a colleague has written one generic "update" helper that sends PATCH for both Zoom groups and Zoom users. It looks tidy, and she wonders whether it is correct.

It is not. The Zoom SCIM2 API, Zoom's API for managing users and groups, updates the two resources with different HTTP methods. The Zoom Plugin's SCIM2 reference in Anthropic's knowledge-work-plugins repository shows:

```
PATCH /scim2/Groups/{groupId}   Update a group
PUT   /scim2/Users/{userId}     Update a user
PATCH /scim2/Users/{userId}     Deactivate a user
```

PATCH is right for a group, but on the user path PATCH is the deactivate operation. The shared helper would therefore call that operation when the intent was an update. Ingrid asks for two code paths: PATCH for group updates and PUT for user updates.